**Q: Foundry direct for Claude for M365: what inference host, and does a proxy change it?**

The host is `<resource>.services.ai.azure.com`, the Microsoft Foundry inference endpoint. Replace `<resource>` with the name of your Foundry resource. Microsoft Foundry was formerly called Azure AI Foundry.

A proxy does change it. If your organization puts its own gateway or proxy in front of Foundry by setting `azure_base_url`, that URL is the one to allowlist. Connections made while `azure_base_url` is set do not call `<resource>.services.ai.azure.com`. Either way, the entry is in addition to the domains always required for third-party (3P) deployments with Microsoft Entra ID sign-in, such as `pivot.claude.ai` and `login.microsoftonline.com`.